**Does it matter for Enterprise Frontier Safeguards whether our university is public or private?**

Yes, it changes what you collect for the Enterprise Frontier Safeguards (in beta) application in Anthropic's Verification Portal. Both kinds of university add an accreditation ID, and both may leave out the registration number. For a private university, the adjustments end there, so it still provides the majority owner and the finance figure (a publicly available number such as revenue or number of employees, with its source). A public university also supplies a government web page that names it, and it can skip the finance figure and the majority owner. A separate legal entity, or a government-owned or controlled lab, enterprise or fund, still gives its registration details.